**Is my app allowed to author a `tool_use` block itself? The repo's `AGENTS.md` keeps changing and teammates can edit it.**

It is, and on Claude models with preserved thinking it's one way to deliver such text in a `tool_result`. Declare a file-reading tool on the first request, or add it later in a system message, and have your code answer Claude's calls to it. After the next user message, append this pair, with matching IDs and nothing between them:

```json
[
  {
    "role": "assistant",
    "content": [
      {
        "type": "tool_use",
        "id": "toolu_app_agents_md_1",
        "name": "read_file",
        "input": { "path": "AGENTS.md" }
      }
    ]
  },
  {
    "role": "user",
    "content": [
      {
        "type": "tool_result",
        "tool_use_id": "toolu_app_agents_md_1",
        "content": "The file's text"
      }
    ]
  }
]
```

Claude's answer follows the pair. Both messages stay in the history, and each new version of the file gets its own appended pair under a new `id`.